**Briefing: Who Authorizes a Zoom App That Calls APIs**

This briefing summarizes the authorization options in the App Types reference of the partner-built Zoom plugin for Claude, which is part of Anthropic's knowledge-work-plugins repository.

**The main split.** The reference's decision guide separates two cases. A backend that calls Zoom APIs for its own account should use a Server-to-Server OAuth app. An app that calls APIs on behalf of users should be a General App with Admin or User OAuth.

**No user involved.** A Server-to-Server OAuth app performs backend automation without user authorization, and it requires no user interaction. The data it accesses belongs to the developer's own account. It can include webhooks and WebSockets, and the reference rates it best for automation, reporting and integrations.

**Acting for users.** A General App, the modular Zoom Marketplace app type, takes one of two OAuth types:

| OAuth type | Scopes used | Authorization covers |
|---|---|---|
| Admin | Admin scopes (`*:admin`) | The entire account or specific users |
| User | User scopes | Only the users themselves (self-service) |

**What scopes control.** In a General App, scopes define which API methods the app can call. They are limited to specific resources, and Zoom reviews them when the app is submitted. The choice of OAuth type determines whether the app works with admin scopes or with user scopes.